**Getting a thread object outside Python and TypeScript**

Instead of adding the `message-threads-2026-08-12` header and tracking response ids by hand, a program can obtain an SDK helper that manages Claude's message threads (beta) for it. The entry point lives on the client's beta messages resource. Ruby 2.2.0 and newer writes it `client.beta.messages.thread(...)`, and PHP from 1.2.0 `$client->beta->messages->thread(...)`. Java, starting at 3.2.0, passes a builder result: `client.beta().messages().thread(ThreadCreateParams.builder()...build())`. Go (`github.com/anthropics/anthropic-sdk-go/v2` v2.2.0 onward) is the one whose method has a different name, `client.Beta.Messages.NewThread(anthropic.BetaMessageThreadCreateParams{...})`.